**Q: I'm working through the Claude Cookbook notebook on contextual retrieval, and I'd love to see scores for top 5, top 10 and top 20 all at once instead of running three separate evaluations. Is there a shortcut?**

Yes. The guide (published September 13, 2024) defines a Python helper, `evaluate_and_display`, for this. Give it a database instance, either the guide's basic `VectorDB` or its `ContextualVectorDB`, and the path to a JSONL evaluation set:

```python
results = evaluate_and_display(
    base_db, "data/evaluation_set.jsonl", k_values=[5, 10, 20], db_name="Baseline RAG"
)
```

It evaluates each k and prints a table of Pass@k, the metric for whether correct chunks land in the first k results, with a pass rate and a score per row. Omitting `k_values` defaults to `[5, 10, 20]`, and `db_name` is an optional label. The return value maps each k to its results.